Prophecy DataGPT, a plugin for Claude, lists several uses for business teams. Prophecy says such a team can go from raw data to a trusted report in plain language, with the team's own definitions applied. The company also says DataGPT turns messy, multi-tab Excel workbooks into clean tables on the team's data platform.